Every control in claude.ai Security posture, meaning one recommended setting or practice such as single sign-on, comes with a display name and an identifier, and the identifier is identical for all organizations. Two further values are optional. A control can have `current_value`, its current value, and `desired_state`, its recommended value. An information-only control shows why they cannot be assumed: it has no recommended value at all.